Only two of her company's chat assistants should reach the billing tools, and Fatima, a security lead at a software firm, wants the tightest way to say so in the Claude Tag gateway sample.

The README of anthropics/claude-tag-wif-gateway-sample calls pinning exact agent subjects the default and the strongest check, to be used when the use case allows it. A subject is the token value that identifies one agent, in the form `wimse://identity.anthropic.com/org/<YOUR_ORG_ID>/agent/<AGENT_ID>`. Fatima adds each of the two subjects as an exact-match entry under `principals` in `config.yaml`.

Two conditions come with pinning. She adds only subjects that start with her organization's Subject prefix, shown in the **Connect a gateway** dialog. She also has to update an entry when its channel is recreated, because an agent's identity is tied to its channel and a recreated channel has a new subject.